**I got a 409 back while changing a Workspace through the Claude API. What does `workspace_changed_concurrently` mean?**

In the Claude API's beta organization Workspaces endpoints, `workspace_changed_concurrently` is an HTTP 409 error. It tells you that some other request changed the same Workspace, so your request left one setting untouched: the one named in `field`. The error's `details` object has the type `BetaWorkspaceChangedConcurrentlyErrorDetails`, which carries `error_code: "workspace_changed_concurrently"` and `field`, the request field whose change was refused. The documented value of `field` is `"inference_data_privacy.human_review"`, though other values may be returned.